Study Participation Data, which Anthropic collects from people in its research studies, surveys, or interviews, may be processed to provide, maintain and facilitate optional services and features that enhance platform functionality and user experience. For this purpose the Supplemental Anthropic Interviewer Privacy Policy names two legal bases: consent, where requested at the point of collection, and legitimate interests.